**During a Console test run, can I actually talk to the agent and see what's happening, or do I only get a final result?**

You can interact with it and follow along. The Claude Console's inline session runner starts a test session for a Claude Managed Agents agent (the feature is in beta), and that session gives you two things to do. You send messages to the agent, and you watch the event stream, which is the flow of events that the session produces. Neither requires leaving the page where you configured the agent, so you can compare what the agent does with the system prompt and tools that you chose.